**Is there anything built into Anthropic's tooling that comes up with test cases for a prompt, or do I script that myself?**

Anthropic shipped a built-in option on July 9, 2024. On that date, the Developer Console gained the ability to automatically generate test cases for your prompts, with Claude doing the generating. If your prompt sorts support emails into categories, for example, the feature had Claude produce test cases for that prompt in place of ones you would write yourself. It was released as a Developer Console feature. The same day's release also added an output comparison mode to the Console, for viewing the outputs from different prompts side by side.